**Developer notes: Claude Design with Claude Code and shipping platforms**

Developers can reach Claude Design, Anthropic's product for turning a described idea into a visual, without leaving a Claude Code session on desktop or in the terminal. One way is to ask Claude to turn an idea into a design. The other is a command that creates, edits, and syncs design projects:

```
/design
```

A second command pulls a design system in from Claude Code to Claude Design:

```
/design-sync
```

Material flows in both directions. Claude Design imports from a codebase or from DOCX, PPTX, and XLSX files. On the way out, work can be exported as HTML, PDF, or PPTX, handed off to Claude Code, or sent to another app. Each artifact also has a link for sharing, which is private by default.

Eight tools connect with Claude Design: Adobe, Canva, Gamma, Lovable, Miro, Replit, Vercel, and Wix. Four of them describe a route from design to running software. Vercel says designers and developers can take a first concept to "a polished, on-brand interface, then push it straight to Vercel to ship." Replit says that with the Claude Design MCP integration, builders can design on-brand apps in Claude Design and "build, refine, and ship them in Replit." According to Lovable, people can bring their ideas to life inside Lovable as "production-ready applications." Wix states that Claude Design connects to Wix Headless, "giving designers a straight path to Wix's backend infrastructure without leaving their creative process."